**Just checking my understanding: to add a service account as a member of a workspace in the Claude API, I POST to the same URL that I'd use to list them, right?**

Yes, that's correct. The Create Service Account Workspace Member endpoint in the Claude API shares its path with the List endpoint, and only the HTTP method differs:

```
POST /v1/organizations/workspaces/{workspace_id}/service_accounts
```

A GET on that path lists the members, while a POST creates one. Authenticate the create call with an OAuth access token that has the `org:admin` scope. That token can come from `ant auth login --scope org:admin` or from a workload identity federation rule, and an Admin API key will not be accepted in its place.